**`budget` and `usage.list_cost` on the session object**

`budget` and `usage.list_cost` are the two session fields for following spend in Claude Managed Agents (beta). The first holds the cap, `max_list_cost`. The second holds the consumed list cost, which is usage priced at public list rates; Java and PHP call it `usage.listCost`, and C# and Go call it `Usage.ListCost`. On a session paused with the stop reason `budget_reached`, the consumed figure equals the cap or sits slightly over it, because the request that crossed the cap finished before the pause took effect.